# Five mistaken assumptions about the Anthropic Terraform provider

Each statement below sounds plausible and is wrong. The credential rules apply to the Claude API.

**"I must supply every beta header myself."** Each `beta_` resource type calls a beta API, and the provider already sends any beta header that all calls to that API need. You list a header in the type's `betas` argument only when it is an additional one, such as a header that a single argument needs. Not every type has `betas`.

**"An auth token is its own kind of credential."** A token in `ANTHROPIC_AUTH_TOKEN` or the provider block's `auth_token` is judged as the credential it came from. A token obtained through the federation environment variables is judged as a federation profile.

**"With `org:admin`, Terraform can change anything in the organization."** Certain changes need the Claude Console. Managing a federation rule that grants `org:admin` is an example.

**"A key scoped to the organization reaches more than any other key."** A personal or service account key scoped to the organization can't manage Claude Managed Agents resources through the provider until the provider block sets `workspace_id`. It can't manage service accounts, workspace service accounts, or federation resources. Managing workspaces with it requires that its user or service account has the admin organization role.

**"Destroy always archives Managed Agents resources."** Agents and deployments are archived, permanently. Others are deleted: `anthropic_beta_environment`, `anthropic_beta_vault`, `anthropic_beta_vault_credential`, and the document behind `anthropic_beta_memory`. An `anthropic_skill` is deleted with all of its versions, and an `anthropic_beta_memory_store` is deleted unless it is archived. On a resource with deletion protection, which is on by default, `terraform destroy` stops with an error instead.